**Name-derived mount paths in `EnvironmentWorker`**

`EnvironmentWorker`, on claiming a self-hosted Claude Managed Agents work item whose session has memory stores, downloads every store into a directory under `/mnt/memory/`. The store's name determines the directory: "User Preferences" maps to `/mnt/memory/user-preferences/`. Cloud sessions use this same path. No field lets a developer set it, and the agent learns about the location from the session's system prompt. This download is done by the Python, TypeScript and Go SDK workers; the `ant` CLI worker doesn't mount stores.